An employee who can't add a local folder or MCP server in unified Claude, the Claude Enterprise experience combining chat and Cowork, needs a check outside Organization settings: the organization's device management tool, which holds the device policy for the Claude desktop app. A missing model is handled elsewhere. When a previously used model can't be selected, the helpdesk opens the Models page or the role's Models tab and reviews the model allowlist and Efficient mode.